**Will my voice help train Claude?**

Marco is a sales representative who spends much of his day on the road between clients. His employer provides Claude for Work, and he has started talking to Claude on his phone between appointments to draft follow-up emails. A colleague mentioned that some apps learn from people's voices, and now he wonders whether his speech is feeding into model training.

He is using dictation, the Claude mobile apps feature that converts spoken words into a text prompt. For Anthropic's commercial products, including Claude for Work and the Anthropic API, Anthropic does not use a person's voice from dictation to train its models. Marco's account falls under those commercial terms. His audio recording is also deleted after the speech is converted to text, though the chat text itself is retained according to Anthropic's retention periods.